Priya runs an online plant nursery and has built a connector so that customers can use Claude to look through her stock. Her testers complain that a login screen appears the moment they add it, even when they only want to know whether ferns are available.

That is the normal behavior: a Claude connector that uses OAuth sign-in asks each person to sign in as soon as they add it. Priya needs lazy authentication, sometimes called mixed auth, on her MCP server. With it, Claude can connect, list the server's tools, and call the tools that don't need the person's account right away. The OAuth sign-in is requested only when Claude calls a tool that does need the account. A stock lookup would run immediately, and a request for past purchases would bring up the sign-in prompt inline in the conversation.